Dana builds a medication viewer that sometimes opens from inside an electronic health record (EHR) and sometimes starts on its own. In both cases it has to learn which patient is meant and who is signed in. The fhir-developer skill in Anthropic's Claude for Healthcare plugin lists the SMART on FHIR scopes for this in smart-auth.md.

When the app opens from the EHR, the `launch` scope provides EHR launch context, and the token response includes `patient` and `encounter`. When it runs standalone, `launch/patient` provides patient selection and returns `patient`, while `launch/encounter` provides encounter selection and returns `encounter`. To identify the signed-in person, Dana requests `openid fhirUser`, which provides user identity through an `id_token` carrying a `fhirUser` claim.